To confirm that an extracted value really rests on the note it came from, each non-null field's cited passage (`span`) is compared with that note's text and must match word for word. The outcome is attached as `span_verified`. This test happens in the calling session and is deterministic, without model judgment. It is the span check in the validation step of clinical-note-extract, a skill in the healthcare plugin of Anthropic's anthropics/healthcare repository.